**Which files and folders does the Claude Code installer touch on macOS and Linux?**

*Need the list before I run it.*

The Claude Code install writes to these places on macOS and Linux:

- `~/.claude/downloads/` receives the binary that the install command downloads.
- `~/.local/bin/` holds the `claude` launcher.
- `~/.local/share/claude/` stores each version it downloads.
- `~/.local/state/claude/` contains its lock files.
- `~/.cache/claude/` is for staged downloads.
- `~/.claude.json` is your global config file, where the installer records the install method.
- Shell startup files such as `~/.zshrc` get a `PATH` line, when the installer prints `Added to PATH`.

Some of these defaults move if you've set `XDG_DATA_HOME`, `XDG_STATE_HOME`, `XDG_CACHE_HOME` or `CLAUDE_CONFIG_DIR` in your shell.